During a rollback rehearsal, the platform team behind an online furniture store scales a component down to zero, and a little later it is running again. Nobody on the team restarted it. Their deployment is managed by Argo CD.

Automated sync explains the symptom. When a tool such as Argo CD manages a self-hosted Claude Managed Agents deployment, its automated sync can undo manual changes and restart what an operator stops. That matters in a database restore, which undoes every pause made after the backup: whatever starts sandboxes has to stay stopped until the agents are paused again.

The team should turn off the tool's automated sync before the restore, ahead of stopping anything. Sync stays off until two conditions both hold: everything runs again, and the tool's source matches what the team deployed.